Of the Claude 4.x models, only Claude Opus 4.8 appears on the Microsoft Foundry (hosted on Azure) list for summarizing a conversation at the application's request. Three others have this Messages API beta, on-demand compaction with the `compact-2026-09-04` header, on Microsoft Foundry (hosted on Anthropic) and on the Anthropic managed and Google managed versions of Claude Models on Google Cloud, but are left off the Azure-hosted list. They are Claude Sonnet 4.6, Claude Opus 4.6 and Claude Opus 4.7.